# Memo to the budget owner: two sources of avoidable Claude API spend

You asked which oversized inputs in our Claude agents are worth engineering time. Anthropic has published measurements for two that we have.

**1. Spreadsheets pasted into prompts.** When Claude must calculate over a table, the better route is to upload the file with the Files API and have Claude query it by code execution. Anthropic compared the routes using a 1,862-row public CSV and 25 questions covering sums, filtered counts, group-bys and a date filter, with pandas supplying the reference answers. On Claude Sonnet 5, pasting cost $5.01 and got 7 right. Uploading cost $0.40, about one twelfth, and got all 25. The gap traces to some 91,000 input tokens of table repeated in every pasted request. Claude Opus 5 showed the same pattern. Neither route used prompt caching.

**2. Tool definitions that go unused.** Here the test used an issue-triage agent on an earlier model, equipped with its own two tools and a catalog of real definitions from public MCP servers, reaching 502 tools. Loading them all raised the run from $0.55 to $1.02 as the schema tokens per request grew. Marking the extras `defer_loading`, so that tool search fetches a definition only on demand, held the run at $0.56 for every catalog size. Accuracy stayed in one range either way, and the model never called a wrong tool.

**Recommendation.** Fund the spreadsheet fix first, because it improved answers as well as cost in Anthropic's test. Treat tool deferral as a pure cost project: at the scale tested, surplus definitions were expensive but did not make the agent less correct.